After a Supabase key rotation, for example, the production default key built into the QuickDesign CLI binary may need replacing. One way is to run `quickdesign auth config set supabase_anon_key <key>`. Either key format works: the new `sb_publishable_...` key or the legacy anon JWT. Two parts of `@quickdesign/cli` depend on it, namely token refresh and the `design` subcommands, which query PostgREST directly and rely on row-level security to limit results to the user. The other way to override the key is the environment variable `QUICKDESIGN_SUPABASE_ANON_KEY`:

```bash
export QUICKDESIGN_SUPABASE_ANON_KEY="<your supabase anon key>"
```